`tab_id` is an optional field, a string or null, in the inputs of the `left_click_drag` and `left_mouse_down` browser actions of the Claude beta Messages API. It names the browser tab that the action should be applied to. When the field is omitted, the action defaults to the active tab. This `left_mouse_down` input has no `tab_id`, so it acts on the active tab:

```json
{
  "target": { "type": "coordinate", "x": 300, "y": 220 }
}
```